**Our team uses Claude chats, projects and files, and I'd like a running log of who did what. Does Anthropic expose anything like that over HTTP?**

Yes: the Activity Feed in the Compliance API, read with `GET https://api.anthropic.com/v1/compliance/activities`. It records six broad areas of activity across your organization: authentication, chat, file, project, administrative, and platform. Entries come back in reverse chronological order, so the most recent event is first.

Each entry has a `type` naming what happened, and there are hundreds of distinct types. A new chat appears as `claude_chat_created`, for instance, and an uploaded file appears as `claude_file_uploaded`. The Compliance API has to be enabled for your organization, and the key you call with needs the `read:compliance_activities` scope.